# Information that exists only before the delete

Deletes through the Compliance API, which serves Claude Enterprise organizations, are permanent. They remove content, and in some cases they also remove the means of finding related content. Two procedures therefore begin with a read.

## Files that Claude gave a user

In the unified Claude experience, deleting a chat removes almost all of the files Claude gave the user. A file survives when another chat or project in the organization uses it, and files given before October 8, 2026, can survive any kind of chat delete. After the chat is deleted, the API has no endpoint that lists these leftovers by chat.

The IDs must be gathered early. While the chat exists, Get chat messages returns `claude_file_` IDs in `generated_files` and in `files` on assistant messages. It stops returning them after the delete, and even beforehand it might not list every file that remains. The removal itself is flexible: each ID can go to Delete file either before or after the chat is deleted. That call removes the file even where another chat or project depends on it, and a file that was already deleted yields 404.

## Projects in the new projects experience

Deleting one of these projects, which hold remote sessions rather than chats, runs in the order export, delete, confirm. The export draws on sessions, attachments, and the owner's chats. The session list can be short some older sessions that the delete still removes.

The owner's chats belong in the export because Delete project can affect chats in any project or in none, and its response never identifies them. List chats finds them when `user_ids[]` holds the owner's ID and `project_ids[]` is omitted.